`--enable-oidc-issuer` and `--enable-workload-identity` are the two flags of `az aks update` that prepare an Azure Kubernetes Service (AKS) cluster for Entra Workload Identity, the Microsoft Entra path that pods use for Workload Identity Federation with the Claude API.

```bash
az aks update \
  --resource-group <RESOURCE_GROUP> \
  --name <CLUSTER_NAME> \
  --enable-oidc-issuer \
  --enable-workload-identity
```

Enabling workload identity also installs the `azure-workload-identity` mutating webhook. A manual deployment of that webhook is needed only on clusters that are not AKS.